The sample ticket-classification prompt on Anthropic's customer support solutions page opens by giving the model a role: "You are an AI assistant specialized in classifying customer support tickets." The model must assign a ticket to the most appropriate category from a predefined list and explain its reasoning. Two template variables, placeholders filled in with real content, carry the inputs, each wrapped in XML tags:

```
<category_list>
{{CATEGORY_LIST}}
</category_list>

<ticket_content>
{{TICKET_CONTENT}}
</ticket_content>
```